`created_at`, a top-level field in the JSON envelope of a Claude Managed Agents webhook, records when the event occurred. Its value is a timestamp such as `2026-03-18T14:05:22Z`. It does not say when Anthropic attempted to deliver the notification to the endpoint. That second clock is in the `webhook-timestamp` HTTP header, which every delivery carries and which gives the time of the delivery attempt.